**Reflection questions in the Delegation and Diligence lesson**

The Delegation and Diligence lesson of Claude Academy's AI Fluency for Creative Work course offers two reflection questions. The first asks whether you could defend a Delegation call, a decision about what to hand to AI, if a peer challenged it. The second asks which Diligence check (Creation, Transparency or Deployment) you found yourself wanting to skip, and what that tells you.